**A conversation about a research agent that has run too many searches**

"Our agent on Claude Opus 5.6 runs dozens of web searches, and every result sits in the context," Priya said. "Does that matter if we're under the limit?"

"It can," Tomas answered. "Context is finite and gives diminishing returns, and irrelevant content degrades focus. Context editing, a beta feature of the Claude API, selectively clears content as the history grows. For an agent with heavy tool use, the strategy to look at is `clear_tool_uses_20250919`. Once Claude has processed a search result, the old text isn't needed."

He showed her a request in the Python SDK:

```python
response = client.beta.messages.create(
    model="claude-opus-5-6",
    max_tokens=4096,
    messages=[{"role": "user", "content": "Find recent work on battery recycling"}],
    tools=[{"type": "web_search_20250305", "name": "web_search"}],
    betas=["context-management-2025-06-27"],
    context_management={"edits": [{"type": "clear_tool_uses_20250919"}]},
)
```

"With only the type given, the other options take their defaults. Clearing starts when the context grows past the configured threshold."

"Which results go?"

"The oldest ones, in chronological order, and the API does it automatically."

"Won't Claude see a gap where the result was?"

"It sees placeholder text. The API puts that in place of each cleared result to indicate that the result was removed."

"And the queries that Claude sent to the tool?"

"Those are the tool calls, the tool use parameters. They stay by default, because only results are cleared. Setting `clear_tool_inputs` to `true` clears the calls along with the results."